Three squads at a mobile-game publisher each ran a copy of the old connection from Claude to player analytics, and each deploys differently. All three scaled their copy to zero, and each needs a different finishing move.

The connection is a replaced Claude Enterprise MCP tunnel marked "This is a beta tunnel". The Helm squad chains the uninstall to the pod wait, using the default name `mcp-tunnel`:

```bash
kubectl -n mcp-tunnel wait --for=delete pod --timeout=330s \
  -l app.kubernetes.io/instance=mcp-tunnel,app.kubernetes.io/component=gateway &&
  helm uninstall mcp-tunnel -n mcp-tunnel
```

The other two leave out `helm uninstall` and the `&&` before it. Once the pods are gone, the Argo CD squad, which turned off automated sync before scaling down, deletes that install's Application. The `kubectl apply` squad deletes the resources in that install's manifests from the cluster.